# Specification: A Pre-Send Check for Agent Skills Requests (Python)

This spec describes a small Python function that inspects request arguments before they go to the Claude Messages API. The requests use Agent Skills, which are folders of instructions, scripts, and resources listed under `container.skills`.

**Rule 1: count.** A request may carry up to 20 Skills.

**Rule 2: fields.** Each entry must have `type` and `skill_id`. The `version` field pins a specific version and may be omitted, so the check does not demand it.

**Rule 3: tool.** Entries in `container` do not suffice by themselves. The `tools` array must also include the code execution tool, for example `{"type": "code_execution_20250825", "name": "code_execution"}`.

```python
def check_skills_request(container, tools):
    skills = container["skills"]
    assert len(skills) <= 20
    for skill in skills:
        assert "type" in skill and "skill_id" in skill
        assert skill["type"] in ("anthropic", "custom")
    assert {"type": "code_execution_20250825", "name": "code_execution"} in tools
```

The last line checks for the tool entry that this application sends.

**Test data.** Valid entries look different for the two types:

| `type` | Example `skill_id` | Accepted `version` forms |
| --- | --- | --- |
| `anthropic` (pre-built by Anthropic) | `pptx`, `xlsx`, `docx`, `pdf` | A date like `20251013`, or `latest` |
| `custom` (uploaded by the developer) | `skill_01AbCdEfGhIjKlMnOpQrStUv` | An ID like `skver_01AbCdEfGhIjKlMnOpQrStUv`, or `latest` |

**Cases that should pass.** `{"type": "anthropic", "skill_id": "docx"}` passes without a version. `{"type": "custom", "skill_id": "skill_01AbCdEfGhIjKlMnOpQrStUv", "version": "latest"}` passes too.

**Cases that should fail.** The function rejects a list of 21 entries, an entry that has only `skill_id`, and a correct Skill list paired with an empty `tools` array.